# How to develop and ship a Claude Code plugin with the tools from 2.1.76 to 2.1.80

Claude Code, Anthropic's agentic coding tool for the terminal, changed several parts of plugin work across five releases.

**Load plugin directories.** Version 2.1.76 limited `--plugin-dir` to one path per use in order to support subcommands. Repeat the flag to load more than one directory:

```bash
claude --plugin-dir ./plugin-a --plugin-dir ./plugin-b
```

The same release added the `worktree.sparsePaths` setting, which makes `claude --worktree` use git sparse-checkout to fetch only the directories you need in a large monorepo.

**Store state and configure agents.** Version 2.1.78 introduced `${CLAUDE_PLUGIN_DATA}` for persistent state that survives a plugin update. `/plugin uninstall` asks before deleting that data. Agents shipped inside a plugin gained the frontmatter fields `effort`, `maxTurns` and `disallowedTools` in that release, and 2.1.80 brought `effort` frontmatter to skills and slash commands, where it overrides the model effort level on invocation.

**Validate.** Run `claude plugin validate`. Since 2.1.77 it checks the frontmatter of skills, agents and commands along with `hooks/hooks.json`, catching YAML parse errors and schema violations. That release also renamed `/fork` to `/branch` (the old name stays as an alias) and let `/copy N` copy the Nth-latest assistant response.

**Distribute.** Version 2.1.80 added the marketplace source `source: 'settings'`, which lets you declare plugin entries inline in settings.json. From 2.1.79, `CLAUDE_CODE_PLUGIN_SEED_DIR` accepts several seed directories joined by the platform path delimiter, which is `:` on Unix and `;` on Windows:

```bash
export CLAUDE_CODE_PLUGIN_SEED_DIR=/opt/seed-a:/opt/seed-b
```

Version 2.1.79 also put a 2-minute per-attempt timeout on the non-streaming API fallback, so that sessions do not hang indefinitely.